**Worked example: a customer reviews a SaaS agreement with review-contract**

Suppose a commercial lawyer uses the review-contract skill from the Legal Productivity Plugin in anthropics/knowledge-work-plugins. She types the command in the form below and supplies a DOCX file.

```
/review-contract <contract file or URL>
```

A PDF, pasted contract text, or a link to a document in Box, Egnyte or SharePoint would also have been accepted. Had she supplied nothing, the skill would have had Claude ask for the contract.

Next come four questions about side, deadline, focus areas and deal context. She says she is the customer and gives a deadline, which affects how issues are prioritized, but she skips the other two. The skill directs Claude to go ahead on partial context and note its assumptions.

After the playbook step, the analysis identifies the contract type, here a SaaS agreement. According to the skill, the type affects which clauses are most material. Her side matters too: the skill says it "fundamentally changes the analysis," since limitation of liability protections, for example, favor different parties.

Imagine the agreement contains an uncapped indemnity. The skill has Claude read the whole contract before flagging it, because clauses interact and a broad limitation of liability may partially mitigate an uncapped indemnity. For indemnification, the key review points are scope, mutual vs. unilateral, cap, IP infringement and data breach. For limitation of liability, they are cap amount, carveouts (exceptions to the cap), mutual vs. unilateral and consequential damages.